**Q: Go SDK, tool runner. Where's the callback for catching a tool's error before Claude gets it?**

There isn't one at present. The tool runner is the beta helper that executes your tools and loops over Claude API requests automatically, and its Go version does not currently let you intercept errors on their way to Claude. If your handler returns an error, the runner internally converts it to a tool result flagged `is_error: true`.

Your point of control is the handler itself. Deal with the error there, and return a result containing the text you want Claude to read in place of returning the error. Go doesn't log a failed tool for you either, so write any log line in the handler as well.